**Responding to `a hook changed this call's input after the model wrote it` in Claude Code**

When Claude Code auto mode denies a tool call with this reason, the message also instructs Claude to issue the call once more as recorded. A second denial shows that the hook changes the input every time. You then have two ways forward: turn off the mod or hook that makes the change, or leave auto mode and approve the call yourself. The hook in question can be a mod's `tool.call` or `turn.step` hook, or a `PreToolUse` settings hook.